A senior associate at a large firm and her former classmate, now a company's staff counsel, are both about to set up the same AI governance tool. Each wants to know what to look up beforehand about who approves what.

The cold-start interview of the ai-governance-legal plugin, from Anthropic's claude-for-legal repository, asks different questions depending on practice setting. A midsize or large firm is asked about its approval chain, its billing thresholds, and who signs off above the user. An in-house team is asked about its escalation matrix, who the GC or CLO is, and when something goes to the business. Both settings then follow the standard escalation chain in Part 4 of the interview. Since an escalation matrix is probably written down somewhere, the skill tells Claude to prompt for a link or a paste before asking anyone to type it from memory.